Web search appears with the same declaration in two common Claude API tool pairings. For a research agent it sits next to code execution:

```json
{
  "tools": [
    { "type": "web_search_20260209", "name": "web_search" },
    { "type": "code_execution_20260521", "name": "code_execution" }
  ]
}
```

For cite-then-fetch, where Claude searches and then retrieves only the relevant pages in full, its partner is web fetch:

```json
{
  "tools": [
    { "type": "web_search_20260209", "name": "web_search" },
    { "type": "web_fetch_20260209", "name": "web_fetch" }
  ]
}
```